**Q: How do I get a list of my hosts out of Datadog's API, and is there a quick way to get just the counts?**

The Datadog REST API endpoint reference in the `datadog-api` skill, part of the datadog plugin in Anthropic's claude-tag-plugins repository, gives one endpoint for each job. `GET /api/v1/hosts` lists hosts and accepts the params `filter`, `sort_field`, `sort_dir`, `start`, `count`, `from` and `include_muted_hosts_data`. For numbers only, `GET /api/v1/hosts/totals` returns the active and up host counts.

Requests go to your Datadog API base URL, written `${DD_API}` (for example `https://api.datadoghq.com`), with the API key and application key as headers:

```
curl "${DD_API}/api/v1/hosts/totals" \
  -H "DD-API-KEY: ${DD_API_KEY}" \
  -H "DD-APPLICATION-KEY: ${DD_APP_KEY}"
```